# Troubleshooting: a Claude Enterprise MCP tunnel deployment cannot reach `api.anthropic.com`

**Situation.** You are installing the tunnel stack for an MCP tunnel in Claude Enterprise, and the deployment can't be given access to `api.anthropic.com`. The same entry applies when you can't hand the deployment a setup token.

**Resolution.** Either limitation is a reason to use your own certificates. Under this approach you create the certificate authority (CA) for the tunnel stack's proxy yourself. Creating the proxy's server certificate as well is optional.

**Why it works.** A person registers the CA instead of the stack. Someone with the Owner or Primary Owner role adds it in claude.ai. As a result, the stack runs without a setup token and without access to `api.anthropic.com`. It still needs a connect token, so keep that credential in your plan.

**Smallest change.** When the missing token or missing access is your only constraint, the option called "your own CA" covers it:

- You create the CA, and an Owner then adds it.
- The CA key is placed in the deployment.
- The stack's setup component issues the server certificate and renews it.

**When that is not enough.** Your own CA alone doesn't fit if the CA key has to stay out of the deployment, or if you deploy with `kubectl apply` or Kustomize. Both cases require that you supply your own server certificate too.

**If the tunnel is already running.** Suppose an existing install uses a setup token and is about to lose its access to `api.anthropic.com`. Moving a running install to a different certificate option is done by replacement: a second install, using the new option, takes the place of the first.